An Owner who wants every new Claude Enterprise project to carry a cost code can set the tag's Projects option to "Required." The requirement covers only projects newly created on the web, so older projects stay as they are. Editors on the web may swap a required value for another but cannot delete it, while the beta Admin API can delete it. No setting freezes a value: any project editor can change project tags and clear optional ones, because tags can't be locked.